# Reading the object that Approve Connector Request returns

Approve Connector Request, in the Claude Admin API's beta Connectors API for Claude Enterprise organizations (unavailable to Claude Console organizations and those with HIPAA readiness enabled), returns a `BetaConnectorRequest`. The object collects what the organization's current members asked for regarding one directory connector. It has no ID of its own, so `directory_connector.id` addresses it. This sample uses placeholder IDs and shows only the `id` of `directory_connector`:

```json
{
  "type": "connector_request",
  "blocked": false,
  "connector_id": "mcpsrv_...",
  "created_at": "2026-10-01T09:00:00Z",
  "directory_connector": {"id": "mcpd_..."},
  "latest_requested_at": "2026-10-02T14:30:00Z",
  "resolution_id": "rsln_...",
  "resolved_at": "2026-10-03T08:15:00Z",
  "resolved_by": {"type": "api_actor", "api_key_id": "apikey_..."},
  "status": "approved"
}
```

`status` describes the requests and says nothing about whether the connector is enabled now. It is `pending` while anyone waits, and otherwise shows the latest decision, `approved` or `denied`, from the API or claude.ai.

`connector_id` is the organization's Connector for the listing, however it was added, and is null when there is none, including after a removal. `blocked` is true when a Connector Request Block stops members from asking.

`created_at` marks when the earliest current requester asked, and `latest_requested_at` marks the most recent ask. Timestamps use RFC 3339.

`resolution_id`, `resolved_at` and `resolved_by` describe the decision behind `status`, and all three are null while `pending`. Every requester answered by a decision shares its `resolution_id`, which is also null for decisions older than such identifiers. An Admin API key appears as `api_actor`, even once deleted. An owner in claude.ai appears as `user_actor` with `user_id`, `name` and `email_address`. `resolved_by` is also null if that owner left the organization or deleted their account, or if Anthropic enabled the connector.